Attaching a verified identity to each Claude Code request on Google Cloud is done by having developers sign in through their company's identity provider, for example Google Workspace. The service handling this sits between Claude Code and Claude on Google Cloud, and the organization hosts it itself inside its own Google Cloud project. Delivered within the `claude` binary developers already run, it is called the Claude apps gateway.